**Does `tool_choice` force another tool call after a resume?**

*I use forced tool use on the Claude API and just enabled Resumable Messages. I've always thought of `tool_choice` as per request, so I'm worried each resuming request will make the model call the tool again and I'll get duplicates.*

With Resumable Messages (beta, header `resumption-2026-10-08`), `tool_choice` applies to the turn as a whole, even though a turn can span several requests. When a turn pauses and you continue it with the resumption token, the model that paused isn't forced into making another call. Don't write code that expects a forced `tool_use` block in each response: the last response of the turn might contain none, so collect the calls across all of the turn's responses.